Setup for offering Enterprise Frontier Safeguards (EFS) to customers on Claude Models on Google Cloud (Anthropic managed) or Claude Platform on AWS opens with two steps, in this order:

1. An admin accepts the terms, starting from the Verification Portal.
2. The company asks its Anthropic account team for the remaining setup steps.

These two actions only start the process. The rest of the procedure is whatever the account team supplies in response to the second step.